Omar, a technical writer, has an old script that refers to the engineering team's Confluence Cloud area as `ENG`. He is moving it to the newer v2 REST API and wonders what to put where the paths now ask for an ID.

The two versions identify things differently. As the confluence-api skill in Anthropic's claude-tag-plugins repository notes in its endpoint reference, v1 used string space keys such as `ENG`, whereas in v2 space IDs, page IDs and comment IDs are numeric strings. A v2 call needs the numeric ID, which Omar can look up via this query:

```
?keys=ENG
```

With the number in hand, he fills it into v2 paths, for example to list the pages in the space:

```
GET /api/v2/spaces/{spaceId}/pages
```

The v1 endpoints he still uses, such as `/rest/api/space/{key}/settings`, continue to take the key.